**Q: What is Claude allowed to count when it scores job applicants with the small-business plugin?**

Only the rubric counts. The hiring-screener skill, part of Anthropic's small-business plugin in the GitHub repository anthropics/knowledge-work-plugins, has a fair-screening rule that reads "Score only against the rubric." The rubric here means the skills, experience and requirements stated in the job post, and the skill tells Claude to let nothing else enter the score. If the post asks for commercial rooftop unit experience, that criterion gets scored. An impression of the applicant that the post never asked about gets no weight. The skill's fair-screening reference gives two reasons for the rule, one legal and one about the quality of the shortlist.